Executives, product managers and engineers need different views of product metrics, so a single dashboard shared by all three groups is the wrong design. For that reason, building one dashboard for every audience is treated as an anti-pattern by the metrics-review skill, which reviews and analyzes product metrics as part of the product-management plugin from Anthropic.